**Copying a tool's matching habits to the environment goes wrong**

Writing a bare domain on a web tool's list takes in its subdomains, and it is easy to assume the environment treats bare domains alike. Claude Managed Agents (beta header `managed-agents-2026-04-01`) does not: under `limited` networking, a cloud environment list of `["example.com"]` leaves the tool entry `docs.example.com` uncovered. Covering it takes either the full host name, `["docs.example.com"]`, or the wildcard form, `["*.example.com"]`. Without a leading `*.`, an entry in `allowed_hosts` matches a single host only.